**Where should eval answers be stored?**

A fixture mounted in an agent's container, a file its bash or code-execution tool can open, a readable tool result and the system prompt all count as reachable from the model's context. None of them may hold the expected outputs, rubrics or reference answers used to score a Claude-powered app. The grader, the component that judges each output, is the only place for that material. Arranging an eval this way is known as isolating ground truth from the model under test.